**I always get lost stacking filter rules to pick who gets a campaign. Does Migma in Claude make me do that too?**

It lets you skip the filters. With Migma, the email marketing plugin on the Claude marketplace, you describe who you want to reach, and Migma uses AI to suggest segments, meaning groups within your audience that fit the description. The reasoning Migma gives in its listing is about relevance: it says relevant emails keep subscribers around, lift engagement and help every campaign convert. Those benefits are Migma's claims about its product.